With `include_inherited=true`, the workspace list endpoint of Claude's Rate Limits API (Admin API) returns a `data` entry for every rate limit group that applies to the workspace and has an organization-level value. Whether the workspace overrides anything in the group plays no part. A model group, meaning a set of models that share limits, applies as soon as the workspace can access at least one model in it.